**Making a Python MCP server sessionless**

When a Model Context Protocol (MCP) server built on the Python SDK should issue no session IDs, the developer switches it to stateless mode. In Python that takes one boolean, `stateless_http`, set to `True`:

```python
stateless_http=True
```

SEP-2567, "Sessionless MCP via Explicit State Handles", created on 2026-03-11, names this as the Python way of getting the behavior. In the SEP's description, the mode is implemented as the SDK not generating a session ID.